Changes to the users of a Zoom Video SDK session on Windows arrive in three argument shapes, going by the API reference in the partner-built Zoom plugin of Anthropic's knowledge-work-plugins repository. A lone `IZoomVideoSDKUser*` is passed to `onUserManagerChanged` and `onUserNameChanged`. The user helper plus one user goes to `onUserHostChanged`. The user helper plus an `IVideoSDKVector<IZoomVideoSDKUser*>* userList` goes to `onUserJoin` and `onUserLeave`. All five are methods of the C++ callback interface `IZoomVideoSDKDelegate`.

```cpp
virtual void onUserNameChanged(IZoomVideoSDKUser* pUser) = 0;
virtual void onUserManagerChanged(IZoomVideoSDKUser* pUser) = 0;
virtual void onUserHostChanged(IZoomVideoSDKUserHelper* pUserHelper,
                              IZoomVideoSDKUser* pUser) = 0;
virtual void onUserJoin(IZoomVideoSDKUserHelper* pUserHelper,
                       IVideoSDKVector<IZoomVideoSDKUser*>* userList) = 0;
virtual void onUserLeave(IZoomVideoSDKUserHelper* pUserHelper,
                        IVideoSDKVector<IZoomVideoSDKUser*>* userList) = 0;
```